`"stream": true` is a setting in the body of a request that creates a Message with the Claude Messages API. With it set, the response is streamed incrementally using server-sent events (SSE). Text, tool use, and thinking all arrive in the stream as deltas, which are partial updates to the response content.

```json
{
  "model": "claude-opus-5-6",
  "max_tokens": 1024,
  "messages": [{"role": "user", "content": "Hello"}],
  "stream": true
}
```